**Reading where a Claude Tag credential applies**

To see which requests receive a Claude Tag Bundle's secret, check two parts of the credential object: the hosts and the path beginnings. In the sample response from the Claude API's beta Update Bundle Credential endpoint, the credential goes to the host `api.example.com` for paths that start with `/api/v1/`. The host sits in the array `allowed_hosts`, shown as `["api.example.com"]`. The path start sits in the array `path_prefixes`, shown as `["/api/v1/"]`.